**Q: Where do I deploy the SSH host allowlist for Claude Desktop? We have server-managed settings, and some machines use a policy helper. Is setting it once enough?**

With server-managed settings, once is not enough. Put the same `sshHostAllowlist` list in the server-managed settings and on each computer. This managed-only key holds the hostname patterns that Desktop SSH sessions may connect to.

In a deployment without server-managed settings, Claude Desktop reads the key from one managed source by default.

The policy helper needs separate attention. Desktop doesn't read `sshHostAllowlist` from a policy helper, so on those machines, set the key in the policy or file that names the helper.